**A correction typed while Claude's code is running**

"Use the staging branch instead," a user writes, while a run of Claude's code from programmatic tool calling is still in progress. An async tools application on the Claude Messages API can't forward that sentence yet, and the same would hold during an unfinished server tool call or MCP connector call. It buffers the text and checks each new response until all such work has completed. Until then, the only content it puts in a `user` message is `tool_result` blocks.